**Q: I'm new to running a collector. I want Claude Desktop's logs saved in a folder on the collector's machine. Does anything need preparing first? Ours runs in a container, if that matters.**

Yes, and the container does matter. To store the OpenTelemetry logs of Claude Desktop on third-party (3P) in a folder, create `/var/log/claude-otlp` before you restart the collector with its new file exporter.

Give the account that the collector runs under permission to write to the folder. Allow only that account and the people who analyze the files to open it, because the records identify users and can hold captured content.

Since your collector runs in a container, put the folder on a volume that outlives the container.